The IT help desk at a publishing house uses a request form where managers type the role they want for a colleague. People write "admin", "dev" or "finance", and Lukas translates each answer by hand before making the change in a Claude API Workspace. He wants a dropdown that offers only valid choices.

Lukas makes the change through Update Workspace Member, a beta organization endpoint of the Claude API. Its `workspace_role` body parameter, of type `BetaWorkspaceRole`, accepts five values, and these become the dropdown entries:

- `"workspace_admin"`
- `"workspace_billing"`
- `"workspace_developer"`
- `"workspace_restricted_developer"`
- `"workspace_user"`

Every value begins with `workspace_`, so short forms such as "admin" are not on the list. The form passes the selected string as `workspace_role` in a POST to `/v1/organizations/workspaces/{workspace_id}/members/{user_id}`.